A serverless function that handles POST requests at `/api/submit`, a Netlify DB setup with Drizzle ORM and a users table, an edge function that redirects based on geolocation, and image CDN transforms for responsive thumbnails are four things a developer might ask Claude to build on Netlify. All four appear as example prompts on the marketplace listing of the Claude Code plugin Netlify Skills.